According to the returns-analysis skill in Anthropic's anthropics/financial-services repository, dividend recaps (recapitalizations) or interim distributions affect a private equity deal's IRR, its internal rate of return, significantly, and they should be included if they are planned. The skill also warns against forgetting transaction costs. It puts them at typically 2–4% of enterprise value (EV) and notes that they reduce Day 1 equity value.